No request body is needed to test an external key against a customer's KMS from the command line, which is why this command sets `Content-Length: 0` on its POST:

```bash
curl https://api.anthropic.com/v1/organizations/external_keys/$EXTERNAL_KEY_ID/validate \
    -X POST \
    -H 'Content-Length: 0' \
    -H 'anthropic-version: 2026-10-21' \
    -H "Authorization: Bearer $ANTHROPIC_API_KEY"
```

It authenticates with an Anthropic API key in the `Authorization` header and reaches Validate External Key, an endpoint in the Claude API's beta organization API.